**Q: On Claude Platform on AWS, my understanding is that the KMS key for a Workspace has to be single-Region and in the Workspace's Region. Correct? Ours is also in a different AWS account.**

Correct: on Claude Platform on AWS, your organization's own key must be a single-Region key in the same Region as the Workspace. The Workspace's `external_key_id`, the field that references its customer-managed encryption key, holds the AWS KMS key's ARN on that platform. A key outside the Workspace's AWS account, like yours, can be attached only by updating an active Workspace. The key is validated against the Workspace when it is attached, so a key-policy problem is reported as an error on that request. The Anthropic Terraform provider's `anthropic_workspaces` data source shows the value read-only.